**My understanding is that ordinary MFA and weekly API key rotation are enough for Defense Access in Claude's Cyber Verification Program. Still true?**

Only until February 28, 2027. For Defense Access in the Cyber Verification Program (CVP), your organization attests that it has multi-factor authentication (MFA) and replaces API keys at least every seven days.

Starting February 28, 2027, two requirements tighten. Defense Access also requires phishing-resistant MFA, and static or long-lived API keys are no longer allowed. Participants who haven't met the updated requirements by that date have their CVP access turned off until they do. Anthropic recommends moving to Workload Identity Federation now, ahead of the deadline.